**I'm new to Claude plugins. If I add GitHub CLI Health Check, what do I actually get, and what does it look at?**

You get one skill, named github-cli-health-check. It runs a health check of the GitHub CLI, the `gh` command-line tool, and covers four things: it verifies that `gh` is installed, verifies authentication, lists repos, and checks the API rate limit.

The plugin's Claude marketplace listing describes the skill as "runtime-aware", meaning that its behavior depends on where it is running. On the Claude Code cloud Routine path, it uses native `gh`. The GitHub CLI Health Check plugin has a second path as well, a Cowork scheduled task that runs via Desktop Commander and uses the `gh` on the Mac host.